**Briefing: OneSignal's Channels, User Tools, and Sending Tools in the Claude Marketplace**

**What it is.** The Claude marketplace on claude.com lists a connector named OneSignal. It is delivered as the OneSignal MCP server and offers agentic access, meaning access for AI agents, to OneSignal's customer engagement platform for messaging, users, and analytics.

**Channels.** OneSignal's listing claims that agents can help create personalized omnichannel messaging. The channels it names are push, email, SMS, RCS, in-app messaging, and Live Activities.

**Tools for users, aliases, identities, and subscriptions.** Six tools on the listing relate to this area:

- `create_user`
- `create_subscription`
- `create_alias_by_subscription`
- `create_or_update_alias`
- `get_user_identity`
- `get_user_identity_by_subscription`

Four of these begin with `create_` and two begin with `get_`.

**Tools for sending volume, email, and provider metrics.** Another six tools relate to the sending side:

- `check_send_volume`
- `get_active_warm_up_schedules`
- `get_email_domains`
- `get_email_reputation`
- `get_provider_metrics`
- `get_provider_metrics_timeseries`

Of this second group, `check_send_volume` is the one name that starts with `check_`, and the remaining five start with `get_`. Email, one of the six messaging channels, is named directly in two of them, `get_email_domains` and `get_email_reputation`. Provider metrics also has two entries, the second of which adds `_timeseries` to the name of the first.

**Adding it.** The OneSignal page in the marketplace carries an "Add to Claude" button, which opens in a new tab.